Invoked skills in Claude Code, meaning skills whose full body has been loaded during a session, are re-injected when the conversation is compacted. The re-injection has a limit: a single token budget is shared across all the invoked skills. When many skills have been invoked in one session, Claude Code drops the oldest ones first.